A retired engineer is curious about Anthropic's courses but dislikes creating yet another login. He also wants to know what gets passed along when Claude looks up a lesson for him in the middle of a long chat.

The Claude Academy connector requires no account and no sign-in. It doesn't know who he is, and it doesn't see his conversation with Claude. What reaches the connector is limited to what Claude sends for a lookup: search words, filters, or a page path. When an item is displayed as an interactive card in an app that supports cards, the card itself requests the pages, images, and exercise code it needs. The rest of what he and Claude have discussed stays out of the connector's view.